Getting Claude to write a coherent story with multiple characters and clues that interlock is the opening subject of a talk about building a murder mystery game business. The listing labels this account "zero to shipped." The talk belongs to Code with Claude London, and its claude.com URL gives the title as "From idea to income: how I built an AI-powered murder mystery game business with Claude."